**Q: In the Claude beta Messages API, a `compaction` entry in `usage.iterations` tells me how many tokens of context were compacted away, right? Mine shows only a few thousand, which seems low.**

No, the entry measures something else. A `compaction` entry reports the token usage of the compaction operation itself, meaning the server-side request that summarizes the context being closed. It does not report the size of the context that was compacted away.

A small number is therefore not a sign of a fault. The entry's counts can be much smaller than the closed context: for example, a compaction that closes a ~200k-token context can report only a few thousand tokens.